**Q: My external drive shows up at `/run/media/alex/USB`. Does Claude Code guard deletes there, or only under `/mnt`?**

Claude Code guards them there too. Its mounted drive prompt, which appears on macOS, Linux, and WSL, covers a recursive `rm` or a `/*` removal of these path shapes:

- Under `/media`: `/media/<user>`, `/media/<user>/<drive>`, and `/media/<user>/<drive>/<name>`.
- Under `/run/media`: `/run/media` itself, `/run/media/<user>`, `/run/media/<user>/<drive>`, and `/run/media/<user>/<drive>/<name>`.

Every placeholder is exactly one path segment. Both `/media/alex` and `/run/media/alex/USB/build` match, so a recursive `rm` on either is flagged with the reason `Dangerous rm operation on mounted drive path: <path>`.